**Q: I'm new to Claude and my company hasn't picked a cloud yet. Which basics will work wherever we end up?**

Claude is offered on five platforms: the first-party Claude API, Claude Platform on AWS (operated by Anthropic), Amazon Bedrock, Google Cloud Vertex AI and Microsoft Foundry. All five have these as generally available (GA):

- Messages, streaming and tool use
- PDF input, citations and search results content blocks
- adaptive thinking and effort, plus extended thinking
- prompt caching (5m and 1h)
- token counting
- 1M context windows
- the client-implemented bash, text editor and memory tools
- async tools, for custom tools only

Bedrock needs extra care with newer models. It serves Claude Fable 5.2 and Claude Mythos 5.2 only on its `bedrock-runtime` endpoint, where support can differ, and token counting for those two models is unconfirmed there.